**Worked example: giving LangChain agents email with the AgentMail plugin**

Suppose a developer has written several agents in Python with LangChain and wants them to send and receive email without using her own mailbox. The AgentMail plugin in the Claude marketplace fits the case, since it provides an agent with an address separate from the user's mailbox and supports creating inboxes, sending and receiving messages, automating email workflows, and creating accounts with AgentID. Three of the plugin's components match her three questions.

*How should the inboxes be arranged?* This is an architecture matter, so `agent-email-patterns` is the relevant component. It explains why a dedicated inbox suits an agent better than a human email account, covers infrastructure and provider tradeoffs, and includes the one-inbox-per-agent pattern among its designs for AI agents that communicate over email.

*How do the LangChain agents get email tools?* The answer is `agentmail-toolkit`, which adds AgentMail tools to agent frameworks using the TypeScript or Python AgentMail Toolkit. LangChain is one of the frameworks it is meant for. Had she built on Vercel AI SDK, OpenAI Agents SDK or LiveKit Agents, or needed MCP (Model Context Protocol) adapters, the same component would apply.

*What if she wants to write code for webhooks or allow/block lists?* That work falls to the component named simply `agentmail`, which is for building with the AgentMail SDK (software development kit) in TypeScript or Python. Besides webhooks and allow/block lists, it covers inbox, message, thread, draft, attachment, domain, pod and WebSocket workflows, as well as programmatic agent sign-up.